Permission requests, questions and suggested tasks began to appear inside the conversation for Claude Desktop users in third-party (3P) deployments on 2026-10-20. From the same date, those users could see Claude's plan, a box with the next step when a turn ended, and suggested next actions, and could open side chats in a pane with `/btw`. All of these came to Code tab sessions in v3.1623.0.